Intermittent 403s puzzle the developer of a print-on-demand shop. One function creates, updates and archives workspaces in the company's Claude Console organization using an API key, and only certain calls are refused.

The pattern lies in what each call touches. The Admin API treats these workspace requests as sensitive actions, which need an `org:admin` access token by default:

- `POST /v1/organizations/workspaces` or `POST /v1/organizations/workspaces/{workspace_id}` containing `external_key_id`, which sets the workspace's external key.
- The same two requests containing `inference_data_privacy`, which sets the workspace's External Storage or human review.
- `POST /v1/organizations/workspaces/{workspace_id}/archive`, when that workspace has External Storage attached.

These change where data is stored or how it's protected. The developer sends them with the access token and unsets `ANTHROPIC_API_KEY`, because the SDK and the `ant` CLI send the key if both are set.